**Designing alerts for when Anthropic acts against one of our Claude end customers. What are my options, pull or push?**

Both arrived in October 2026. They work on user profiles, which tell Anthropic which end customer each API request is for.

- **Pull (October 21):** profiles gained the `enforcement_status` and `enforcement_actions` fields. Listing profiles with the `enforcement_status[]` filter finds those with an open restriction or ban.
- **Push (October 20):** the Admin API added organization webhooks, with one event type for a profile being restricted or banned and another for that restriction or ban ending.

The webhooks launched in beta with the `webhooks-2026-10-07` beta header, and you had to request access from your Anthropic account team. If you lack that access, build on the fields and the filter.